**A colleague said that you escape a customer-managed key by spinning up a fresh workspace. We're on Claude Enterprise. Same trick?**

No, that advice describes Claude Platform. There, a customer-managed encryption key (CMEK) is attached to a workspace, so a team can create a new workspace with another key, or with none, and move its traffic over. Claude Enterprise works at a different level: you add the key to the organization itself. Once it's added, there's no way within that organization to change to another key or to stop using CMEK. Adding the key can't be undone, so treat the choice as permanent for that organization.